# Design note: rolling out Claude for Excel on an Enterprise plan

This note is for admins who deploy Claude for Excel, the add-in that brings Claude into Excel, through the Microsoft 365 Admin Center. It covers the client requirement, label blocking, and two usage limits to pass on to users.

**Client builds.** The add-in depends on SharedRuntime support in Excel. Older Microsoft 365 Excel builds below the SharedRuntime threshold do not run it, so assigning the add-in to a group does not help people on those builds. Supported Windows installations have a Microsoft 365 subscription and build 16.0.13127.20296 or later.

**Sensitivity label blocking.** An organization can block Microsoft Purview sensitivity labels in Claude. The feature is available on Enterprise plans. Once blocking is on, Claude behaves as follows:

| Situation | Result |
|---|---|
| The workbook has a blocked label | Claude does not work with it |
| An attached file has a blocked label | Claude does not upload it |
| Claude cannot read the workbook's label | Claude does not work with it |

Support staff should know the third row. A user can find that Claude will not work with a workbook because its label is unreadable, and not because the label was blocked.

**Sensitive models.** Claude for Excel is not recommended for models that contain highly sensitive or regulated data unless proper controls are in place.

**File trust.** Whether a file is trustworthy is a separate question from its label. Users should work only with trusted spreadsheets, because a file from an external source can hold hidden instructions, known as prompt injections, that manipulate the add-in into extracting data, modifying records, or performing destructive actions.